An oceanography lab keeps its analysis scripts in two Python repositories, one older and one new, and a postdoc wants the code in each to stay consistently styled while he works with Claude Code.

The answer depends on which config files each repository holds. The claude-automation-recommender skill in the claude-code-setup plugin detects them and recommends a hook, a command that runs automatically in response to a Claude Code event.

If it finds `pyproject.toml` with black/isort, `.black` or `setup.cfg`, it recommends a PostToolUse hook that formats Python files with Black/isort, for consistent Python formatting. If it finds `ruff.toml`, or `pyproject.toml` with `[tool.ruff]`, it recommends a PostToolUse hook that lints and formats with Ruff, which the skill values for "fast, comprehensive Python linting."

The older repository has `setup.cfg` and matches Black/isort. The new one has `[tool.ruff]` in `pyproject.toml` and matches Ruff.